**Our app is still on Ruby 3.1. Can I drop Anthropic's gem in today, and if not, what has to change?**

You'll need to upgrade Ruby first. The Anthropic Ruby SDK, the library that gives Ruby applications access to the Claude API, requires Ruby 3.2.0 or higher, so 3.1 falls short. Any Ruby application at 3.2.0 or above can use it.

Once the runtime is upgraded, installation is one Bundler command, run in your project:

```bash
bundle add anthropic
```

The gem's name is `anthropic`, and that command adds it to your application's `Gemfile`.